Kwame supports the developers at a game studio. Their Claude Code tasks already run on the studio's build servers, but each one starts the same way, so people paste setup instructions into their first prompt. He wants to shape the sessions centrally.

The studio uses a Claude Code self-hosted environment, which executes cloud sessions inside its own network on runners, programs that claim queued sessions and start Claude Code for them. This feature is in public beta on Team and Enterprise plans and is off by default. Sessions in it can be customized in five ways:

- wrapper scripts, which supply per-session credentials
- lifecycle hooks
- on-demand runners
- MCP servers
- permissions

Kwame can go through the pasted instructions and move what fits into these mechanisms. The developers keep starting sessions from claude.ai, the mobile and desktop apps, or the terminal with `claude --cloud`.